The ChartMogul plugin on the Claude marketplace has three cash flow tools and two currency tools. The cash flow set is `cash_flow`, `cash_flow_analytics` and `cash_flow_summary`. The currency pair is `currency_fluctuation` and `currency_fluctuation_summary`. All five are part of the tool list for ChartMogul's MCP server, which gives AI assistants access to subscription analytics, according to the listing.